A platform engineer at a software vendor serves many business customers. Drafting an AI feature on top of Zoom, he adds a step that would create a separate agent endpoint for each customer at sign-up.

That step conflicts with a guardrail in the `zoom-general` skill of the partner-built Zoom plugin for Claude. The skill says not to design per-tenant custom MCP endpoint provisioning, where a tenant is one customer, because Zoom MCP endpoints are shared at instance/cluster level. The guardrail appears under the skill's API vs MCP routing matrix, which cites Zoom's developer documentation at https://developers.zoom.us/docs/mcp/library/resources/apis-vs-mcp/. Following it, the engineer removes the per-customer provisioning step and plans around the shared Zoom MCP endpoints.